`/merger-model`, the accretion/dilution command in the Investment Banking plugin of Anthropic's anthropics/financial-services repository, tells Claude how to handle its inputs in two cases. When the user has provided the acquirer (the buying company) and the target (the company being bought), Claude is to use them. In the other case, Claude is to ask the user for deal details. The command file words it this way:

```
If acquirer and target are provided, use them. Otherwise ask the user for deal details.
```